`id`, `name` and `status` are the three fields on each entry in Anthropic's example `tests.json`, a structured file that a Claude agent uses to track test state across sessions. The entries sit in a `tests` array, and four summary counts follow it:

```json
{
  "tests": [
    { "id": 1, "name": "authentication_flow", "status": "passing" },
    { "id": 2, "name": "user_management", "status": "failing" },
    { "id": 3, "name": "api_endpoints", "status": "not_started" }
  ],
  "total": 200,
  "passing": 150,
  "failing": 25,
  "not_started": 25
}
```

The three sample entries show the statuses `passing`, `failing` and `not_started`.